**What it takes to describe an MCP implementation**

A name and a version, both strings, are the only required parts when a Model Context Protocol (MCP) implementation is described under schema version 2026-07-28. They go in `name` and `version`. Icons, a title, a description and a website address can be added through `icons`, `title`, `description` and `websiteUrl`, but any of these four may be left out. The interface with this shape is called `Implementation`, and a minimal value looks like this:

```json
{ "name": "ExampleServer", "version": "1.0.0" }
```